**`claude_security_scan_project_ownership_transferred` (Claude Compliance API)**

The `claude_security_scan_project_ownership_transferred` activity, modeled as the `ClaudeSecurityScanProjectOwnershipTransferred` object, records that ownership of a Claude Security scan project was transferred to a member of the organization. It is part of the Claude Compliance API feed at `GET /v1/compliance/activities`. Its required fields are `actor`, `new_owner_id`, `scan_project_id` and `workspace_id`. The `new_owner_id` field identifies the person who became the owner, for example "user_...", and `scan_project_id` identifies the transferred project, for example "spj_...".